**Why scANVI suits reference mapping**

scANVI, a model in scvi-tools, excels at reference mapping according to the label transfer reference of the scvi-tools skill in Anthropic's bio-research plugin. Reference mapping means predicting cell types in unannotated query data with a model trained on annotated reference data. The document gives three reasons. scANVI jointly embeds the reference and the query in a shared space. It transfers labels probabilistically. It also handles batch effects between the reference and the query.